**Tests are green, so can the executor ignore the advisor's warning?**

*The advisor flagged a race condition, but my Haiku 4.5 agent's own tests pass. Case closed?*

Not under Anthropic's Haiku coding system prompt block for the Claude API's advisor tool (beta). It tells the Claude Haiku 4.5 executor to give the stronger advisor model's guidance serious weight:

```text
A passing self-test is not evidence the advice is wrong -- it's evidence your test doesn't check what the advice is checking.
```

Two things justify departing from the advice: a followed step fails empirically, or primary-source evidence contradicts a specific claim. If data that the executor already retrieved points one way and the advisor points another, the block forbids a silent switch and asks for one more call to reconcile: "I found X, you suggest Y, which constraint breaks the tie?"